**Cache diagnostics and data retention on the Claude API**

*Prompt caching is eligible across the board. Can I assume `diagnostics` inherits that?*

No, the two differ. Prompt caching in the Claude Messages API is a full "Yes" for both zero data retention (ZDR) and HIPAA readiness. Cache diagnostics (`/v1/messages` with `diagnostics`) is "Yes (qualified)" for ZDR, both Legacy and Enterprise Frontier Safeguards, and is not HIPAA eligible.

"Qualified" means that your prompts and Claude's outputs are not stored, but a bounded technical artifact is retained briefly so the feature can work. Here the artifact is a fingerprint made of cryptographic hashes and token-count estimates, kept so it can be compared against the next request.